Many of the skills used by Notion's Claude agents are "basically auto-maintained," according to Notion product manager Eric Liu. He told Anthropic that once there is a merged pull request or a completed task, Claude identifies the lessons the agent can learn and feeds them back into the skills as updates. The agents belong to External Agents, a Notion feature built on Claude Managed Agents.